**Our GHES sits behind a firewall. Will Claude Code cloud sessions and reviews work?**

They will once Anthropic can reach it. For Anthropic-hosted Claude Code sessions, the GitHub Enterprise Server (GHES) instance has to be reachable from Anthropic infrastructure. Claude needs that access to clone your repositories and to post review comments.

With a firewall in front of the instance, the fix is to allowlist Anthropic's outbound IP addresses. Being able to reach GHES from your own laptop doesn't satisfy the requirement, because in a hosted session the connection comes from Anthropic's side. Raise the allowlist change with whoever manages the firewall when an Owner connects the instance. GHES support is available on Team and Enterprise plans.